A per-command network allow list in Anthropic Sandbox Runtime (srt) is a set of extra hosts registered for one invocation with `registerCommandNetworkLists`. It stays outside the `network.*` configuration. Neither `getConfig()` nor `getNetworkRestrictionConfig()` shows its entries, and the default `injectHosts` scope of a masked credential, which is `network.allowedDomains`, does not grow. A host allowed by such a list still passes through the resolved-address check, which screens the addresses a name resolves to, when it is dialed. Putting an IP literal in the list adds no exemption from that check.